**Q: In Claude Code's `/mcp` panel my server says "MCP endpoint not found at https://mcp.example.com". Did it drop the path from the URL I entered?**

The message leaves the path out, but that doesn't mean your configuration lost it. When an HTTP MCP server returns `404 Not Found`, selecting it in `/mcp` shows `MCP endpoint not found at <origin>. Check the URL in your MCP config.` On v2.1.219 and later, the message names only the origin.

To fix it, print the full URL that you configured:

```bash
claude mcp get <name>
```

Compare the path with the MCP endpoint path that the server documents. If they differ, remove the entry and add it again with the correct URL:

```bash
claude mcp remove <name>
claude mcp add --transport http <name> <url>
```